**Q: Five of us use Claude Code on the same repo, and we keep correcting the same mistakes over and over. How do we make a correction stick for everyone?**

Share a single `CLAUDE.md` file at the repo root, check it into git, and have the whole team contribute to it. `CLAUDE.md` holds rules for Claude, and the Claude Code team's key practice is to add to it anytime Claude does something incorrectly, so Claude knows not to repeat the mistake.

You don't have to write each rule yourself, because Claude is very good at writing rules for itself. After every correction, end your message with:

```
Update your CLAUDE.md so you don't make that mistake again.
```